**New here. How do the recent Claude models rank, and which should I start with for tens of thousands of small jobs I can verify automatically?**

Anthropic's cost measurements cover four newest models. Ordered from cheapest and least capable to most expensive and most capable, they are:

1. Claude Haiku 5.5
2. Claude Sonnet 5.5
3. Claude Opus 5.5
4. Claude Fable 5.2, the frontier model

Your workload has two traits that matter: the volume is high, and you can check the outputs. With that combination, Claude Haiku 5.5 is the model to try first. The most capable model can become too expensive at scale, while the cheapest can miss your quality bar, so measure the results on your own jobs before settling.